MCP tunnel verification in Claude Enterprise can include two separate checks, each aimed at a different part of the setup. Connecting the MCP server's connector from your connector settings in claude.ai checks OAuth sign-in, and it passes when the connector shows as connected after you sign in and approve access. Testing the tunnel with a tool call checks the MCP server's tools. The first check needs a device that can reach the authorization endpoint.